Standard input and output token rates for the chosen Claude model apply when Claude reads a file, inserts lines or replaces text through tool calls. A request to `claude-opus-5-6` is charged at that model's token prices, and a request to `claude-sonnet-4-6` at that model's. This matches how other tools used with Claude are priced, and it is the pricing rule for the text editor tool, which also adds its own extra input tokens to the request.